# Code review: fetching the eligibility list inside a customer loop

A platform on the Claude API submitted Python code to check which of its customers (end customers) qualify for zero data retention (ZDR) through Anthropic's eligibility list. `end_customers` is the platform's own collection of companies.

```python
client = anthropic.Anthropic()

for customer in end_customers:
    file = client.beta.user_profiles.eligibility_lists.download(
        "elst_011CZkZEw1jJdr7oATSiWoB2"
    )
    file.write_to_file("eligibility_list.csv")
```

**Move the download out of the loop.** A version is a complete file, so fetch it once per version rather than once per end customer. An organization gets five downloads a minute, and a sixth within that minute receives a 429 error followed by a 60-second wait.

**Look up the ID.** A hard-coded ID offers no recovery from a 404 on download, where the remedy is to find the newest version and use its ID:

```python
page = client.beta.user_profiles.eligibility_lists.list(
    policy="efs_edc_20261119",
    limit=1,
)

for version in page.data:
    file = client.beta.user_profiles.eligibility_lists.download(version.id)
    file.write_to_file("eligibility_list.csv")
```

These methods need the `platform-efs-attestation-2026-11-05` beta, and the SDK supplies it. Error handling should also retry after a 503 and report a 403 as a credential that lacks the required role.

**Parse for the real layout.** The CSV opens with a header row and has two columns, `legal_name` and `domains`. Split `domains` on semicolons, and allow for companies with no domain at all. Matching runs on the platform's systems, with its own tools or the account team's matching script, and no end-customer names go to Anthropic for this check.

**Store the outcome.** Save the version ID, the date and the result for every end customer. Marking a customer as eligible requires that ID. A match doesn't enable ZDR by itself, since the platform still has to mark the customer and separate their traffic.